**Q: I assumed the finance side of the Productive connector for Claude was read-only, just looking at invoices and budgets. Is that correct?**

No, it can also create financial records. For budgeting and finances, Productive's listing on the Claude marketplace says the connector can both read and create invoices, expenses, payments and purchase orders. It can also check budget and margin status. So a user could ask Claude where a budget stands, or ask it to create an expense or an invoice in the Productive workspace. The listing adds that Claude respects the same permissions the user has in the Productive app and works with live data.